**Stopping a Zoom API chain when an essential step lacks scopes**

Some steps in a sequence of Zoom API calls cannot be skipped, so missing permission for them has to end the run. The Zoom plugin for Claude shows this in its authorization-patterns reference by throwing an error:

```javascript
throw new Error(`Missing required scopes for ${op.name}: ${op.requiredScopes.join(', ')}`);
```

For a step named `getMeeting` that needs `meeting:read`, the text would read "Missing required scopes for getMeeting: meeting:read". This branch belongs to `executeWithDegradation`, and it is taken when the token falls short for an operation whose object sets `required: true`.